**Q: Our plugin marketplace sits in a subfolder of a monorepo, and the version we ship is on a release branch. Can Claude Desktop on 3P handle that, or do I need a separate repo?**

You can keep the monorepo. Entries in the managed-configuration key `allowedPluginMarketplaces` whose `source` is `github` or `git` accept two optional fields. `path` names the folder that contains the marketplace when it isn't at the repository root. `ref` takes a commit SHA, a branch or a tag, and leaving it empty follows the default branch.

```json
{
  "source": "github",
  "repo": "acme/monorepo",
  "path": "tools/marketplace",
  "ref": "release"
}
```

A branch name is not always enough: some automatic installs need a full commit SHA in `ref`. That applies to `auto_install` and `required` on a public host, with a few exceptions.